A nightly job at a comic-book subscription service records which built-in tools the inventory agent has and compares the list with yesterday's. The engineer wrote it out of fear that a tool might be altered underneath the agent without notice.

Claude Managed Agents addresses that fear through versioning. The prebuilt toolset `agent_toolset_20260401` is a versioned, static resource. When the underlying tools change, a new toolset version is created, which is the reason for the `_20260401` suffix in the name. The version is visible in the agent's own configuration:

```json
{
  "type": "agent_toolset_20260401",
  "configs": [
    { "name": "web_fetch", "enabled": false },
    { "name": "web_search", "enabled": false }
  ]
}
```

An agent whose `type` names this version gets this version's eight tools, filtered by its `enabled` settings. Changed tools arrive under a different toolset version, so the nightly comparison has no in-place change to catch.